**`--include-partial-messages` and `--replay-user-messages` in the Claude Code SDK**

`--include-partial-messages` is the CLI flag that gave the Claude Code SDK partial message streaming in version 1.0.109 (September 9, 2025). `--replay-user-messages` came earlier, in version 1.0.86 (August 22, 2025), and replayed user messages back to stdout. Version 1.0.86 also added UUID support for all SDK messages. The Claude Code SDK was renamed the Claude Agent SDK in 2.0.0 (September 29, 2025).

```
--include-partial-messages
--replay-user-messages
```